**Message threads: the workloads they fit**

Message threads, in beta on the Claude Messages API, fit long multi-turn loops. An agent's tool loop and a long chat are typical cases. Without a thread, every turn of such a loop has the whole conversation uploaded, validated and tokenized again. A thread lets the server keep the conversation briefly, so each later request carries only new messages. Requests remain small, and time to first token remains lower and steadier as the conversation lengthens.